Two opposite mistakes produce a 404 error when a Claude Platform key that can read user-profile messages fetches a Safety Case's flagged message. One is requesting a message that has a user profile while giving no ID, or the ID of another user profile. The other is supplying an ID for a message without a user profile. Both involve the `anthropic-user-profile-id` header of the beta Safety Cases API: send it with the matching ID for a user-profile message, and drop it for every other message.